**How to implement any Zoom Windows Meeting SDK feature**

The Zoom plugin in anthropics/knowledge-work-plugins gives a six-step "universal recipe" for adding a feature to a program built on the Zoom Windows Meeting SDK. In the names below, `[Feature]` or `[feature]` stands for the feature being built, such as audio or chat.

1. **Find the header file.** Look in `SDK/x64/h/meeting_service_components/`. Files there are named `meeting_[feature]_interface.h`; `meeting_audio_interface.h` and `meeting_chat_interface.h` are two examples.

2. **Identify the interfaces.** The callbacks, meaning the methods that report events, are in `I[Feature]Event` or `I[Feature]CtrlEvent`. The actions and queries that the program calls are in `I[Feature]Controller`.

3. **Implement the event listener.** Write a class that inherits from the event interface and implement every one of its pure virtual methods. Add logging so that you can see when each event fires.

4. **Get the controller.** Call `meetingService->Get[Feature]Controller()` on the meeting service object, then compare the result with `nullptr`, because the controller might not be available.

5. **Register the listener and use the controller.** Call `controller->SetEvent(new YourListener())`, and afterward call controller methods to use the feature.

6. **Test incrementally.** Begin with nothing but event logging, verify that the events fire correctly, and then add action methods one at a time.

Applied to audio, steps 4 and 5 look like this in the guide, where `AudioEventListener` is a class derived from `IMeetingAudioCtrlEvent`:

```cpp
IMeetingAudioController* audioCtrl = meetingService->GetMeetingAudioController();
if (!audioCtrl) {
    std::cerr << "Failed to get audio controller" << std::endl;
    return;
}
audioCtrl->SetEvent(new AudioEventListener());
```